How much setup does it take to let Claude work on a website? A developer making a parking-permit renewal helper expected to invent a tool name and describe each action, and is unsure what belongs in the request.

The browser use tool on Claude Platform needs one entry in the `tools` array of a Messages API request. Its type is `browser_toolset_20260801`, and it has no `name`. With the Python SDK and `claude-opus-5-6`:

```python
client = anthropic.Anthropic()

response = client.messages.create(
    model="claude-opus-5-6",
    max_tokens=2048,
    tools=[{"type": "browser_toolset_20260801"}],
    messages=[
        {
            "role": "user",
            "content": "Open example.com/permits and tell me how to renew.",
        }
    ],
)
print(response)
```

That entry gives Claude 27 member tools (individual actions such as `navigate` and `read_page`) by default. The request only makes them available. The permit helper still has to run each call in its own browser and return the results.